# Case study: testing a canvas dashboard on Amazon Bedrock

A team wants Claude to check an analytics dashboard using the browser use tool (`browser_toolset_20260801`), which lets Claude read and operate pages in a browser that the team's application runs. They call the Messages API on Amazon Bedrock. Three constraints shape the plan.

**The model.** The team first considers Claude Opus 5.6. On Amazon Bedrock, browser use is not available with it, nor with Claude Fable 5.2, Mythos 5.2 or Sonnet 5.6, although the Claude API supports all four. The Amazon Bedrock options are Claude Opus 5.5, Opus 5, Opus 4.8, Sonnet 5.5, Sonnet 5, Haiku 5.5, Fable 5.1, Fable 5, Mythos 5.1 and Mythos 5. (The platform named Amazon Bedrock (bedrock-runtime) has a separate list.) They pick Claude Opus 5.5.

**The page.** The charts are canvas-rendered and the table is a virtualized list. Highly dynamic pages like these, and pages that re-render on scroll, might not expose stable element references, the best-effort handles that identify elements. Where they are missing, Claude Opus 5.5 falls back to screenshots and coordinate clicks. When a reference has gone stale, the application returns a specific error:

```json
{
  "type": "tool_result",
  "tool_use_id": "toolu_01D7FLrfh4GYq7yT1ULFeyMV",
  "toolset_name": "browser",
  "is_error": true,
  "content": "Error: ref_3 is stale or not found on the current page. Re-read the page to get fresh references."
}
```

**The logs.** To diagnose a blank chart, the team relies on the `read_console` and `read_network` member tools. These are only as complete as the team's own browser automation: they cover what it can capture, starting when it attached to the tab. The team therefore attaches before loading the dashboard, so that requests made during loading fall inside the capture window.